**`max_tokens=64000` and the other fixed main-loop arguments**

`max_tokens=64000` is one of several arguments that stay the same on every main-loop request in Anthropic's Python orchestration mode example for the Claude API, whether multiagent fan-out is on or off:

```python
with client.messages.stream(
    model=self.model,
    max_tokens=64000,
    system=SYSTEM_PROMPT,  # static for the whole session
    output_config={"effort": EFFORT},
    tools=[WORKFLOW_TOOL, BASH_TOOL],
    messages=self.messages,
    timeout=REQUEST_TIMEOUT_SECONDS,
) as stream:
    response = stream.get_final_message()
```

The model is `claude-opus-5-6`, `EFFORT` is `"xhigh"` and the timeout constant is 600. A toggle alters only the system messages within `messages`, which needs a model and platform supporting mid-conversation system messages. The bash tool runs commands with no sandbox.